Seeing an unexpected-editor alert fire for real requires a control with no existing attestation and a result nobody depends on, because a live attestation can alter that control's result in Security posture. Ask a colleague who is able to attest, but absent from the allowlist in your SIEM (security information and event management system), to attest and then clear the attestation. Allow time afterward, since neither activity is sure to appear quickly in the Compliance API Activity Feed. This exercises the sample rule "Someone outside an allowlist changed an attestation."